**Keep computer awake**

**Keep computer awake** is a setting that prevents idle-sleep, located in **Settings > Desktop app** or **Settings > This computer > System**. It matters for local scheduled tasks in Claude Code Desktop, because they run only while the desktop app is running and the computer is awake. A computer that sleeps through the scheduled time causes that run to be skipped. The setting has one limit: closing the laptop lid still puts the machine to sleep.